# Facilitator Q&A: Preparing to Lead the Claude Agent SDK Workshop

**What am I facilitating?**
The anthropics/agent-sdk-workshop repository supplies hands-on materials for claude-agent-sdk-python, the Python Claude Agent SDK. A guided demo sits in `01-guided-demo/`, and the breakouts sit in `02-breakouts/`.

**Who will be in the room?**
Expect VP- and Director-level technical leaders. They are familiar with LLMs and at ease in a terminal, though some have not written production code recently.

**Will I be debugging attendees' code?**
The session is designed so that attendees write none. They flip toggles, choose tool categories and write prompts. Constructs such as `@tool` decorators and `AgentDefinition` objects are there for them to read.

**Where do newcomers get confused?**
Two distinctions cause trouble. One is main agent versus sub-agent, sorted out by asking who defines it, who invokes it and whose context window it uses. The other is tool versus hook, sorted out by asking who triggers it, whether the model is aware of it and what purpose it serves. Comparison tables for both appear in the guide, the FAQ and the cheat sheet, and the repetition is deliberate.

**What should I run before the clock starts?**
Have everyone run `./workshop check`. It detects a wrong Python version, a missing key, or edits made to `.env.example` instead of `.env`.

**Why do two functions build options?**
They serve different purposes. `build_options()` in `01-guided-demo/agent.py` is the readable one, with little abstraction, inline toggles and comments. `_build_options()` in `02-breakouts/_shared/agent_base.py` is the general one, which validates any config module and turns categories into tool names.